# From one prompt string to structured turns

Text Completions, the older Claude API interface at `/v1/complete`, packed an entire conversation into a single string. Two marker constants, `HUMAN_PROMPT` and `AI_PROMPT`, showed where each speaker began. The `anthropic` Python SDK 1.x no longer has `client.completions.create()`, and each call to it must be rebuilt on `client.messages.create()`. Among the 0.x to 1.x changes this is the single one that is not mechanical: the prompt string has to be read and taken apart.

The simplest case is one question.

```python
# 0.x
from anthropic import AI_PROMPT, HUMAN_PROMPT

completion = client.completions.create(
    model="claude-2.1",
    max_tokens_to_sample=256,
    prompt=f"{HUMAN_PROMPT} Why is the sky blue?{AI_PROMPT}",
)
print(completion.completion)

# 1.x
message = client.messages.create(
    model="claude-opus-5-6",
    max_tokens=256,
    messages=[{"role": "user", "content": "Why is the sky blue?"}],
)
print("".join(block.text for block in message.content if block.type == "text"))
```

The markers vanish because the Messages API carries the speaker in a `role` field. Longer prompts split by position. Instruction text sitting ahead of the first `HUMAN_PROMPT` belongs in the `system=` parameter. After that point, each `HUMAN_PROMPT` section turns into a `user` entry in `messages` and each `AI_PROMPT` reply into an `assistant` entry, in the same alternating order.

The model name also differs between the two calls. Completions-era code usually pins a retired model such as `claude-2.x` or `claude-instant-*`, which returns a 404 on any SDK version. A model that is still served can be kept; otherwise `claude-opus-5-6` gets the code running, and the old prompt should be validated against it.